**Q: My company's Google Cloud access to Claude is the Google-managed kind. I want to ask questions about chart-heavy PDFs. Will that work, and would the rules be any different on bedrock-runtime?**

It works, and the rules match on both. Claude Models on Google Cloud (Google managed) and Amazon Bedrock (bedrock-runtime) each offer PDF support for all Claude models through the Messages API, and each accepts base64 sources only. You encode the PDF and embed it in the request as a `document` block; referencing an uploaded file by `file_id` isn't available. Here `pdf_data` is the base64-encoded file, in Python:

```python
{
    "type": "document",
    "source": {
        "type": "base64",
        "media_type": "application/pdf",
        "data": pdf_data,
    },
}
```